A Model Context Protocol (MCP) contributor who wants to leave a role, whatever the reason, starts by telling the appropriate leader, who may be a Core Maintainer, a Maintainer, a Working Group Lead or an Interest Group Facilitator. Helping to hand over work in progress comes next, followed by a move to emeritus status, which carries no ongoing responsibilities or privileges. This sequence is the stepping-down process in the MCP Contributor Ladder, SEP-2148 of 2026-01-15, whose Final text does not reflect later changes.